A research lab's tooling developer wants to know how often colleagues keep the changes that Claude Code proposes to their analysis scripts and notebooks. Her first attempt divides accepted edits by the number of sessions and yields 900 percent.

The Claude Code Analytics API reports accepted and rejected proposal counts for each tool under `tool_actions`: `edit_tool`, `multi_edit_tool`, `write_tool` and `notebook_edit_tool`. The acceptance rate is worked out separately for each tool type as `accepted / (accepted + rejected)`. Sessions play no part in it.

Given this record fragment:

```json
"edit_tool": {
  "accepted": 45,
  "rejected": 5
}
```

the Edit tool's rate is 45 / (45 + 5), or 90 percent. In plain Python, with `record` as one item from the response's `data` array:

```python
edit = record["tool_actions"]["edit_tool"]
total = edit["accepted"] + edit["rejected"]
rate = edit["accepted"] / total if total else None
```

She repeats the calculation with `notebook_edit_tool` for notebooks.